Lena manages a mobile app team and dreads retyping everyone's tickets and time off each time she checks whether the next sprint is realistic. That information already lives in other tools.

The capacity-plan skill in Anthropic's Operations plugin works from details she provides, and it uses two connectors when they are available. If a project tracker is connected, the skill tells Claude to pull current workload and ticket assignments automatically and to show upcoming sprint or quarter commitments per person. If a calendar is connected, it tells Claude to factor in PTO (paid time off), holidays and recurring meeting load, and to calculate the actual available hours for each person. With both tools connected, Lena runs `/capacity-plan` for her team without entering those details by hand.